**Import path for the tool failure class?**

*I know the Anthropic TypeScript SDK has a special error to throw from tools run by `toolRunner()`. Can't remember where it lives or what it accepts. Is a normal `Error` useless here?*

The class is `ToolError`, exported from `@anthropic-ai/sdk/resources/beta/messages`. Throw it inside the tool's `run` function, the callback that does the tool's work, and the failure is reported back to the model:

```typescript
import { ToolError } from "@anthropic-ai/sdk/resources/beta/messages";

// inside run():
if (result.error) {
  throw new ToolError(`Failed to load page: ${result.error}`);
}
```

Pass it a string or text blocks and nothing else, because the Claude API rejects an error result with other content. A normal `Error` isn't useless: if one is thrown instead, its message is converted to a text content block.